Money and counts are kept visually distinct in a data pack: financial figures in millions take `$#,##0.0`, and operational quantities take `#,##0` without a dollar sign. Rates appear as `0.0%`, negative values sit in parentheses in accounting format, and years are text so that no comma is inserted. Subtotals have a single underline above them, totals a double underline below, and headers are 11pt, bold and left-aligned. These are the Step 3.2 rules of datapack-builder, an investment-banking plugin skill in anthropics/financial-services.